Knowing that a service account belongs to four workspaces is not enough for Amara, an IT administrator at a publishing house. She is tidying up permissions and wants to know what role the account holds in each one, particularly where it is an admin. She expected to need a separate lookup per workspace.

One listing covers it. In the Claude API, the beta endpoint List Workspaces For Service Account (`GET /v1/organizations/service_accounts/{service_account_id}/workspaces`) returns one entry per membership, and every entry includes `workspace_role`, the service account's role in that workspace. One example value is `workspace_admin`. Amara can read `workspace_id` and `workspace_role` side by side and flag every entry whose role is `workspace_admin`. She authenticates with an OAuth access token that has the `org:admin` scope, since Admin API keys are not accepted here.